**`stream` and `run_tools_eagerly` as a pair**

`stream=True` and `run_tools_eagerly=True` are the two Python arguments that, given together to the SDK tool runner, enable early start: browser or computer toolset calls (beta) may begin during streaming. TypeScript spells them differently.

```python
stream=True, run_tools_eagerly=True
```

```typescript
stream: true, runToolsEagerly: true
```

Setting `stream` also changes your loop, since each iteration over the runner now yields a stream rather than a message. A call begun this way can't be taken back if the response is later cut off or your loop stops.